**Does my backend have to catch the tool call and post the answer for wrapped MCP tools?** *I assumed I'd need my own listener between the agent and the MCP server.*

Your self-hosted worker does that job. In Claude Managed Agents (beta), an MCP tool declared as a custom tool goes through three steps:

1. The agent emits an `agent.custom_tool_use` event, as it would for any custom tool.
2. The worker in your sandbox, if the call is allowed, sends it to the server on your network over the MCP session it already has open.
3. The worker posts what the server returned as the `user.custom_tool_result`.

The worker answers only tools registered with it. A declared tool that nothing serves leaves the session paused with a `requires_action` stop reason.